**Setup script works locally but fails in a Claude Code cloud session**

*I've ruled out network access, and this script runs cleanly on my own machine every day. Why would the cloud session's setup script still exit with an error?*

Two other common causes come from differences between your machine and the cloud.

First, the script may reference a file or path that doesn't exist in a fresh clone. Claude Code clones the repository fresh for every cloud session, so something present only in your local checkout won't be there.

Second, a command that works locally may need a different invocation on Ubuntu. Review each command with that in mind.

Adding `set -x` at the top of the script shows which command failed, which helps you tell the two causes apart.